**Comparison: FRA, AIA, PIA and Vendor Review**

In Anthropic's claude-for-legal repository, the feature risk assessment (FRA) is the output of the `feature-risk-assessment` skill in the Product Counsel plugin, `product-legal`. It is a standalone, deeper look at one feature or product area, written when a launch review finding deserves more than a line item, and it addresses what could go wrong, the likelihood, the severity and the mitigations. The skill hands off to three other pieces of work, each with its own condition.

| Work product | Command | Condition |
|---|---|---|
| AIA | `/ai-governance-legal:aia-generation [feature]` | An AI feature triggered the deep dive |
| PIA | `/privacy-legal:pia-generation [feature]` | The feature involves new data collection or processing |
| Vendor review | `/ai-governance-legal:vendor-ai-review [vendor agreement]` | The feature uses a new AI vendor, and the review was not already done during the launch review |

**FRA and AIA.** The skill says these two are not duplicates. The FRA is a product-legal decision doc whose job is to frame the decision. The AIA is the governance record, documenting the AI system itself in the format AI governance needs. The AIA command runs in parallel with the FRA or immediately after it, and the skill notes that an AI feature is often what triggers the deep dive.

**FRA and PIA.** The PIA is the privacy-side document. Here the skill expects shared ground, since the FRA's risk section will likely overlap with the PIA's. Its instruction is to flag the overlap so that work isn't duplicated, while still producing both documents, because both need to exist.

**FRA and vendor review.** This handoff takes the vendor agreement as its argument, where the other two take the feature. It is skipped when the launch review already covered it.